Archiving a memory store in Claude Managed Agents on Amazon Bedrock is a one-way action, so the store ID deserves a check before the call goes out. No later step reverses it. The request that performs it is an HTTP POST to the store's own path with `/archive` appended, which makes the full beta route `POST /anthropic/v1/memory_stores/{memory_store_id}/archive`. The object being archived, a memory store, holds agent memories under a name.